**Q: My draft reminder for Claude Fable 5.1 says "call all tools at once." Is there a recommended phrasing, and does it cope with calls that need an earlier result?**

There is, and it is a single sentence:

```text
First privately list what you need next; then request every item that doesn't depend on another's result in this one response.
```

It asks Claude Fable 5.1 for two steps. The model first lists its upcoming needs privately, then requests together the items that are independent of one another. A call that relies on another call's output falls outside that wording, so the sentence doesn't ask for it in the same response. Use it in coding and computer-use loops, where Claude Fable 5.1 might otherwise issue implied independent calls one per turn, and put it at the end of the current request.